**Worked example: price tracking and scripting with TinyFish**

Suppose a developer has added the TinyFish plugin to Claude and is interested in one product page on an online shop. Four needs come up in turn, and each maps to a different component of the plugin.

*Watching the price.* The developer wants to catch a price drop. The fitting component is `tinyfish-monitor`, which sets up a recurring monitor on the page's URL using TinyFish Monitors. The same kind of monitor can track availability. Monitors apply to changes on any web page, and they can also follow a topic across the web over time.

*Running a script.* Next the developer wants to run a Playwright script against the shop. Driving a browser from code is what `tinyfish-browser` is for. It creates a stealth Chrome session that runs remotely and controls that session over CDP. A Puppeteer or Selenium script would call for the same component.

*Fixing the setup.* Imagine that TinyFish then fails to connect. Connectivity is one of the three areas that `doctor` diagnoses and repairs, along with auth and MCP registration. For its config checks, `doctor` calls on the doctor that belongs to the TinyFish CLI.

*Reporting the trouble.* If the developer found a setup step confusing along the way, `feedback` files that as structured feedback by opening a GitHub issue on `tinyfish-io/tinyfish-cookbook`. A bug report, a missing feature or the doctor diagnostic report could be filed the same way.